`BetaBrowserHoldKeyToolUseBlock`, `BetaBrowserHoverToolUseBlock`, `BetaBrowserJavaScriptExecToolUseBlock` and `BetaBrowserKeyToolUseBlock` are tool use blocks in the Claude API's beta Messages reference, and all four have the same shape. Each has `type: "tool_use"`, an `id` string matching `^[a-zA-Z0-9_-]+$`, an `input` specific to its action, a `name`, `toolset_name: "browser"` and an optional `caller`. Their names are "hold_key", "hover", "javascript_exec" and "key" respectively.

```json
{
  "type": "tool_use",
  "id": "call_1",
  "input": { "text": "typeof window" },
  "name": "javascript_exec",
  "toolset_name": "browser"
}
```